**Learning the platform lists by subtraction**

Support for client-side fallback, the Claude SDK middleware that retries a refused request on other models, varies by platform. It is in beta on the Messages API everywhere it appears. The lists are easier to remember as one full set and a few subtractions.

**The full set has twelve models:** Claude Fable 5.2, Fable 5.1, Fable 5, Mythos 5.2, Mythos 5.1, Mythos 5, Opus 5.6, Opus 5.5, Opus 5, Sonnet 5.6, Sonnet 5.5, and Haiku 5.5. Four platforms carry all twelve: the Claude API, Claude Models on Google Cloud (Anthropic managed), Claude Models on Google Cloud (Google managed), and Microsoft Foundry (hosted on Anthropic).

**Subtract one, leaving eleven.** Amazon Bedrock (bedrock-runtime) drops Claude Mythos 5 and nothing else.

**Subtract three, leaving nine.** Claude Platform on AWS drops the three Claude Mythos models.

**Subtract four, leaving eight.** Amazon Bedrock drops the highest-numbered Fable, Mythos, Opus, and Sonnet entries.

**Subtract seven, leaving five.** Microsoft Foundry (hosted on Azure) has the smallest list: Claude Opus 5.5, Opus 5, Sonnet 5.6, Sonnet 5.5, and Haiku 5.5.

*Exercise.* Which models appear on all three AWS options? Remove everything that any of them drops: the three Mythos models, Fable 5.2, Opus 5.6, and Sonnet 5.6. Six remain: Claude Fable 5.1, Fable 5, Opus 5.5, Opus 5, Sonnet 5.5, and Haiku 5.5.

*Follow-up.* Which of those six are also listed on Microsoft Foundry (hosted on Azure)? That platform lists no Fable model, so the answer is Claude Opus 5.5, Opus 5, Sonnet 5.5, and Haiku 5.5.